CNA TAIWAN NEWS, the Claude marketplace connector from Taiwan's CNA (中央社), is not limited to CNA's own articles, yearbook entries and photos. Its listing says that it also draws on publicly available information from third parties, and names government bulletins and fact-checking reports as examples of that outside material. Claude can therefore use both CNA's database content and these public third-party records when working through the connector.